**I'm new to the Control Plane plugin and want to look around before deploying anything. What tools does it have for inspecting, troubleshooting, or exporting?**

Several tools on the Control Plane plugin's Claude marketplace listing fit that purpose, judging by their names. Troubleshooting has `diagnose_workload`, and exporting has `export_terraform`. For templates, the list shows `browse_templates` and `get_installed_template`. The remaining lookup tools all begin with `get_`: `get_pricing`, `get_resource`, `get_app_files`, `get_repository_files`, `get_image_build`, `get_command`, and `get_cpln_skill`. These names sit alongside features that the listing describes, such as diagnosing failures, installing services from the Template Catalog, and exporting a setup to Terraform.